A model newly deployed in Microsoft Foundry doesn't appear for Outlook users who are already signed in, because Claude for Outlook on Foundry direct looks at deployments only at connection time. A test message comes first, with a different model selected if the model menu is present. Users whose message succeeds and who can do without the menu stay signed in. Everyone else logs out and signs in again, after being told that this erases saved Outlook conversations, writing style, and what Claude learned about their writing.